Two kinds of computer login could be affected when Claude Desktop updated to v5.11492.0, released on 2026-11-12: one shared by several people, and one that had signed in by a different method before it moved to the gateway. In third-party (3P) deployments, some people on such logins had to reconnect their connectors on the Claude apps gateway. Reconnecting was needed just once after the update.